A Claude API response that fails to fit its expected Rust type can be read field by field. The beta Anthropic Rust SDK reports the mismatch as a `Decode` error, matched with `CallError::Decode(error)`, and the method for reading the response from there is `unvalidated()`. Note the syntax difference: a successful message exposes the field `message.id`, while the unvalidated one uses the fallible call `message.id()?`.

```rust
Err(CallError::Decode(error)) => {
    if let Some(message) = error.unvalidated::<Message>() {
        println!("{}", message.id()?);
    }
}
```